"Project Meetings" is the term that the Model Context Protocol (MCP) Antitrust Policy uses for project-related or sponsored meetings, conference calls and other forums. The policy's meeting conduct rules bind participants in all of them. The reason is that meetings among actual or potential competitors carry a risk of information being improperly disclosed or discussed in violation of antitrust laws, or of other anti-competitive behavior.